**As I understand it, QuickDesign's Topaz upscale is guessing at texture and not recovering real detail, so the small print on a product label might suffer. Have I got that right?**

That matches the QuickDesign skill's account of `topaz-video-upscale`. The skill says the Topaz model doesn't add detail; it invents plausible textures from neighborhood context, meaning the surrounding parts of the image. Results vary with the subject. Faces hold up reasonably, the skill reports, while fine product detail can soften, and it gives engraving and label text as its examples.